The pods are gone, yet a Claude Enterprise MCP tunnel install that skipped `helm uninstall` still has something left to remove. What finishes the job depends on the deployment tool. An install made with `kubectl apply` needs the resources in its manifests deleted from the cluster. On Argo CD, the object to delete at this point is that install's Application.